**When Anthropic improves a Claude model, how does the improvement reach my app? Do they patch the one I'm already calling?**

They don't patch it in place. Anthropic leaves both the weights and the configuration of an existing Claude model ID untouched, and an updated version is released under a new model ID.

In practice, an app that sends `claude-opus-4-7` keeps getting Claude Opus 4.7. To use Claude Opus 4.8, you change the ID to `claude-opus-4-8` yourself. The absence of a date in these IDs, the format used since the 4.6 generation, doesn't alter this. What can change around a fixed ID is the serving infrastructure, such as the request router, safety classifiers and sampling logic, which is separate from the model's weights.